**Some of my requests are simple and don't deserve a deep treatment. Is there a dial for how much Claude puts into an answer?**

Yes, and Claude Platform calls it effort. The effort feature governs how many tokens Claude spends on a response. It is a trade: you give up some thoroughness in exchange for token efficiency, or you accept more tokens in exchange for a more thorough response.

For your simple requests, leaning toward token efficiency is the use case. For hard problems, effort also figures into model choice. Anthropic suggests starting with Claude Opus 5.6 for most workloads and moving to Claude Fable 5.2 when your evals on Claude Opus 5.6 at higher effort still fall short.